# Code Review: A Python History Builder That Damages Thinking Blocks

This Python helper prepares stored assistant content for replay to the Claude API on a model with preserved thinking. Under that feature, the `signature` on each `thinking` block records the conversation before it and the previous thinking block.

```python
def prepare(blocks):
    out = []
    for b in blocks:
        if b["type"] == "thinking":
            if not b["thinking"]:
                continue
            b = {**b, "thinking": b["thinking"][:2000]}
        elif b["type"] == "tool_use":
            b = {**b, "input": normalize(b["input"])}
        out.append(b)
    return out
```

**Skipping empty blocks.** The `continue` can remove a thinking block from the middle of the sequence. The chain check, which verifies each block's predecessor, then fails, with a header such as `kind=predecessor_missing; pattern=not_applicable`. Re-ordering gives `predecessor_reordered`. Keeping the block while omitting its empty `thinking` field is no improvement, because that returns a 400. Look elsewhere in the codebase for the other usual causes: filters on `type == "thinking"`, serializers that discard unknown block types, a hand-rolled stream parser that loses the `signature_delta`, and strip-and-retry logic that records nothing.

**Truncating the text.** The slice changes what the API returned. That produces a separate 400, `thinking_modified` ("cannot be modified"), and summarizing or re-wrapping the text does the same. Thinking blocks are stored and replayed byte for byte.

**Normalizing arguments.** Writing the result of the app's `normalize` function into history triggers `tool_use_rewritten` (kind `blocks_modified`). Echo the input untouched and hand a normalized copy to the tool executor.

**Requested change.** Return `blocks` unmodified. If thinking must be shed, keep a contiguous window of the original by dropping from the front or the back, and make the strip deterministic and recorded so that later requests repeat it identically.